On her second day on a new team, a junior web developer named Aiko tries to move her Claude Code session to Opus 4.6 and gets a refusal that reads like a note from a colleague:

```text
Model switch to Opus 4.6 was blocked by a PreModelSwitch hook: Opus 4.6 is retired for this project. Use a newer model.
```

The text after the colon was written by a PreModelSwitch hook, which is a hook that answers requests to change models. A hook can supply such a reason when it denies a switch or when it asks for confirmation, and Claude Code displays it. Aiko's session remains on the model it was using before.

When the reason comes from a hook, the remedy is to address what it asks or to pick a model that the hooks allow. Here both lead to the same action: she runs `/model` and selects a newer model.